**The `examples/` folder of commerce-agents**

`examples/` is the npm workspace of the anthropics/commerce-agents repository, and it holds the four example verticals. Every `examples/<vertical>/` folder has the same four subfolders: `api/`, `data/`, `storefront-web/` and `merchant-web/`. The verticals use ports 8000-8003, 3000-3003 and 3100-3103. Two further folders, `examples/demo_common/` and `examples/web-shared/`, contain what the verticals' APIs and web apps share.